`https://auth.claude.com/oauth/authorize` is the authorization endpoint of Sign in with Claude, a beta feature of Claude Platform. It is where the user signs in to Claude and approves the app. The flow starts when the user clicks the app's Claude sign-in button, and the back end answers that click with a 302 redirect to the endpoint. The request's parameters, such as the client ID, redirect URI and scopes, go in the URL's query string.